**Can Terraform toggle Claude Tag read-only mode for me?**

*Everything else in our Claude Tag setup lives in code. I've been hunting for the call that sets read-only mode so a deploy can enable it. What am I missing?*

Nothing: that call doesn't exist. No endpoint in the Claude Tag API (beta, Claude Enterprise organizations only) reads or changes read-only mode, the organization setting that limits manual changes to Claude Tag. Code that calls the API therefore can't enable the mode, disable it, or look up its current state.

All three jobs belong to an organization owner in claude.ai. The owner opens the **Advanced** tab of Claude Tag's **Slack** page and uses the setting labeled **API / Terraform read-only mode** to check the mode, turn it on, or turn it off.